### How does the agent learn what my test runner reported?

Suppose an agent in Claude Managed Agents called a custom tool that runs a test suite on your side, and the suite printed "All 42 tests passed." The session receives that text when your Python client posts it as an event. Build a dictionary holding the ID of the call and the output as a text block, then send it with the Anthropic SDK:

```python
result_event = {
    "type": "user.custom_tool_result",
    "custom_tool_use_id": "sevt_abc123",
    "content": [{"type": "text", "text": "All 42 tests passed."}],
}
client.beta.sessions.events.send(session_id=session.id, events=[result_event])
```

The event type for this job is `user.custom_tool_result`.